**Turning between-call notes into a live activity feed**

A repository-migration agent built on Claude Fable 5.1 can show its user a running feed of findings and next steps. The raw material is the set of brief notes that the model writes between tool calls, which the Claude API delivers as `thinking` blocks. For every such block that contains text, print one status line in the interface. To receive that text, send the `thinking-display-updates-2026-08-18` header, since the option is in beta, and set the `display` field of `thinking` as follows:

```text
display: "updates"
```